"The prompt went past my limit and nothing was removed," reports the developer of a solar-panel quoting agent. The agent's equipment lookups return only a few lines each, and its Python request to the Claude API contains this edit:

```python
{
    "type": "clear_tool_uses_20250919",
    "trigger": {"type": "input_tokens", "value": 30000},
    "clear_at_least": {"type": "input_tokens", "value": 5000},
}
```

The result fits how tool result clearing works in the context editing beta (header `context-management-2025-06-27`). Passing `trigger` is one condition, and `clear_at_least` adds another: if the API cannot free that minimum number of tokens, it does not apply the strategy. Small lookups may not add up to 5,000 tokens. The option exists because clearing invalidates cached prompt prefixes and brings cache write costs, so a minimum helps decide whether the break is worthwhile. It has no default value; the developer can lower it or leave it out.